A URL's host and path, or an app's bundle identifier, can reach your telemetry backend from Claude Code even when `OTEL_LOG_TOOL_DETAILS`, the variable that normally gates tool arguments, was never set. These values arrive in `sdk_host.url` and `sdk_host.bundle_id`, and backend filtering or redaction is the way to remove them where needed. They are examples of the arguments carried by the OpenTelemetry mobile simulator action event.